A Pro, Max, or Ultra subscriber on either a Mac or a Windows computer can have Claude operate desktop apps directly by clicking and typing. The person needs the Claude Desktop application and works in Claude Cowork or Claude Code there. This beta feature is called computer use, and its availability currently stops at those three plans, so people on Team or Enterprise plans cannot use it yet.